# Troubleshooting: Claude Code settings, hooks or plugins that stopped working

Each entry describes a diagnostic that Claude Code 2.1.361 (January 6, 2027) added.

**A dialog says that `~/.claude.json` is damaged.** That dialog gained an option to restore a backup, so you can start the recovery from the dialog itself.

**The project's hooks stopped applying after you moved or renamed the project folder.** Moving or renaming the folder can make settings such as its hooks stop applying. Version 2.1.361 added a warning for this case, and the warning shows the `/cd` command that restores the settings. Run the command as shown.

**Hooks don't run in a session started with `--worktree`.** Check whether the project's `.claude/settings.json` is git-ignored or untracked. The release added a start-up warning for when a `--worktree` session can't run the hooks of such a file, so read what Claude Code prints as the session opens.

**A plugin marketplace won't install.** Open the Errors tab directly:

```
/plugin errors
```

When the cause is that git can't sign in to install the marketplace, the advice given is to sign in and restart.

**You suspect a typo in a sandbox site list or a `domain:` rule.** The release added a check for mistyped hosts in both places. Two commands use it, with different results: `claude doctor` lists the mistyped hosts, and `/doctor` offers to fix them.